Server tools such as web search, web fetch and code execution get automatic prompt caching of their results in the Claude API. After a server tool runs, the API sets a cache breakpoint on its result before starting the next iteration of the agentic loop. Later iterations of the same request then read the growing prefix from cache rather than reprocessing it. The request must already contain at least one `cache_control` marker; without prompt caching, no automatic breakpoint is placed.